**Which Office API call failed? Claude for M365 telemetry sent to Anthropic**

The Office API call that failed, the model in use, request IDs, and built-in tool names all reach Anthropic from Claude for M365. So do counts, durations, error types, a session ID, and the Office app with its platform. These values make up the add-in's diagnostic traces, logs, and metrics. The Office version is an additional field on traces, as is the organization ID, which appears there for users signed in with a Claude account.